Stopping Zoom Campaign SDK methods from throwing starts with holding every method call until the `zoomCampaignSdk:ready` event, a pattern called a ready gate. Next come the key, environment and script URL, each of which should be validated, and then the CSP (Content Security Policy) and domain allow lists. These steps are the checks that the partner-built Zoom plugin for Claude lists under "Campaign SDK Methods Throw" in its Contact Center guide, "Common Drift and Breaks".